Before approving Claude for her legal team, a general counsel asks a blunt question: could an Anthropic employee browse the drafts her lawyers submit?

Anthropic treats human review as a very narrow exception. Data that Anthropic retains from Claude use is processed by automated safety systems, and only for potential harm. A human reviewer can reach content only if the automated safety system has flagged it. When content is flagged for potential serious harm, the review is done by a small, designated set of safeguards personnel. They work under contractual confidentiality with need-to-know scoping, and regulated data categories require two-person approval.

For her approval memo, the accurate summary is that unflagged drafts cannot be reached by human reviewers, while flagged content can be read by that limited group under those controls. She should not write that no person at Anthropic can ever see Claude content.